# Questions and answers: memory stores on self-hosted Managed Agents environments

**Does attaching a memory store look different when the environment is self-hosted?**
No. A Claude Managed Agents session takes the same `resources` entry at creation whether its environment is `cloud` or `self_hosted`:

```python
resources=[{"type": "memory_store", "memory_store_id": store_id, "access": "read_only"}]
```

One session can attach up to 8 stores.

**What does change, then?**
The party that puts the files in front of the agent. In a cloud environment, Anthropic mounts the store as a live FUSE filesystem. In a self-hosted one, the SDK worker downloads a working copy into your sandbox and keeps it in sync. That worker is `EnvironmentWorker`, or its single-item method: `handle_item()` in Python, `handleItem()` in TypeScript, `HandleItem()` in Go.

**Which workers can do that?**
Only those from the Python, TypeScript and Go SDKs. Stores are not mounted by the `ant` CLI worker, nor by the SDKs for C#, Java, PHP, Ruby or Rust.

**My orchestrator starts one container per session. What should the container run?**
There are two possible entrypoints: `ant beta:worker run`, or `EnvironmentWorker(...).handle_item()`, which services one work item that has already been claimed. Either suits a session with no memory. As soon as a session attaches a store, `handle_item()` is mandatory, since the CLI worker will not mount it.

**Are there platforms where this is unavailable?**
Yes. Memory stores on self-hosted environments are not offered on Claude Platform on AWS or on Claude Models on Google Cloud (Anthropic managed).